An organization that runs its global employment through Remote and wants an AI tool linked to that system can find an entry for the purpose in the Claude marketplace on claude.com. The tagline there reads "Connect any AI to your Remote employment infrastructure," and an "Add to Claude" option sits beneath it. The entry is named Remote, and the connector it describes is Remote MCP.